**`availableModels` in a Claude apps gateway policy**

`availableModels` is the model allowlist in a Claude apps gateway policy. For Claude Code sessions signed in to the gateway through `/login`, the `/model` picker is filtered to that list, and a request for a model the policy doesn't grant returns 400. The restriction extends to the model a session starts on before the developer has picked one, so the starting model also has to be one the policy allows.